The `../slack` quickstart is a sibling of the Sentry triage quickstart under `managed-agents/` in the GitHub repository anthropics/claude-quickstarts. The Sentry quickstart's production notes name it as the place that has the webhook pattern. That pattern is relevant when an operator wants the Sentry agent's `TRIAGE_REPORT.md` delivered to Slack: the notes say to register a `session.status_idled` webhook, download the report from the session's files, and post it there.